For two kinds of firm, the Marketing Rule (Rule 206(4)-1) is not the governing advertising standard. Neither its checks nor Section 206 apply to a firm that is solely a broker-dealer, which follows FINRA 2210 and Reg BI. An adviser registered with a state does fall under Section 206, but the state's advertising rule controls, so the Marketing Rule's checks serve as a proxy and the chief compliance officer (CCO) should consult the state's rule. Both positions appear in the Claude for Financial Advisors SEC compliance checklist, a July 2026 snapshot of the rules.